After an upgrade broke a parking-garage app's pricing assistant, its operator tried to put the previous version back, and it wouldn't start. She wants to know whether retrying makes sense.

In self-hosted Claude Managed Agents, the log answers that. If it contains `cannot downgrade`, stop redeploying the old release and restore a database backup instead.

On Kubernetes, the message appears in the server's migration job log, where `$server` holds the server Deployment's name:

```bash
kubectl -n cma-server logs job/$server-migrate
```

Let Helm fail first, skip the remaining redeploy steps, and move to the restore.

On Docker Compose, run `docker compose logs` when the old stack fails to start, and look for the same words.

An old release that refuses the database leaves it unchanged, so restoring is still possible. A restore loses everything written since the backup started.